**Running the on-call handoff automatically each week**

On-call handoff happens at the same hour every week, so Claude Cowork can write the brief as a scheduled task. A weekly task can run `/standup` every Monday at 9am over the prior 7 days of pages, #support-escalations and prod deploys, write the handoff to `Platform/Oncall/<week>.md`, and post it to #oncall. To create a recurring task like that, type `/schedule` in the Cowork prompt followed by those instructions, or open **Scheduled** in the sidebar.